**Briefing: How the PayPal MCP Server Names Its Product, Invoice and Subscription Tools**

**Background.** PayPal, as its connector listing in the Claude marketplace describes it, is a global system for online payments. The listing says that PayPal supports transferring money online and offers an electronic alternative to paper methods like checks and money orders. The connector, called the PayPal MCP server, enables AI agents to interact with that platform through named tools. This briefing covers the 13 tools listed for products, invoices and subscriptions.

**Names that begin with `create_`.** All three groups have at least one: `create_product` for products, `create_invoice` for invoices, and both `create_subscription` and `create_subscription_plan` for subscriptions.

**Names for looking things up.** Products have `list_product` and `show_product_details`. Invoices have `list_invoices` and `get_invoice`. The two pairs follow different patterns: the product list tool is singular while the invoice list tool is plural, and products use `show_` where invoices use `get_`.

**Names that begin with `send_`.** Both belong to invoices: `send_invoice` and `send_invoice_reminder`.

**Names that begin with `cancel_`.** The listing has `cancel_sent_invoice` for invoices and `cancel_subscription` for subscriptions. No tool with this prefix is listed for products.

**The remaining name.** The invoice group is completed by `generate_invoice_qr_code`.

**Totals.** The count comes to three product tools, seven invoice tools and three subscription tools.